An auto repair shop owner lets his office manager edit employee records, and he would like to see what changed before approving pay.

The pay setup checks of the payroll-prep skill, in Anthropic's Small Business plugin, raise these items to him:

- Any pay rate change since the last run, up or down, shown with both rates and the effective date.
- A classification change, such as hourly to salary or employee to contractor.
- A new person with no hire record.
- A person on the last run who is missing from this one.
- A salaried person whose logged hours suggest an unpaid partial week.

For a rate change, the skill's example wording is: "Luis's rate reads USD 32.00 this period, USD 29.50 last period. If that raise is real I'll use it. If not, it is USD 100 a week I would rather ask about."